**Q: I made a second personal Claude account with my new email. Where do I upload my export so my old chats carry over?**

There's nowhere to upload it. Data exported from Claude can't be imported into another personal Claude account, and Anthropic doesn't support migrating data from one personal account to another. The different case is joining a Team or Enterprise organization, where much of your work can move directly into the organization's workspace if both use the same email address.